**Zero `anthropic_access` events this quarter. So nothing at Anthropic touched our content, correct?**

That conclusion goes too far. In Access Transparency, `anthropic_access` events represent human views of covered content by Anthropic personnel. Model serving, safety classifiers and abuse-detection pipelines all process your content as part of normal operation, and none of them generates that event. An empty result says no human view of covered content was recorded, while automated handling went on as usual.

Automated processing does leave a trace in one situation. When it initiates preservation of content, Access Transparency records a `cmek_preserve` event, where CMEK stands for customer-managed encryption key. Check for that event type separately.